**Reporting tabs after navigation**

A stub handler for Claude's browser use tool might answer `navigate` with nothing more than a string like `navigated to https://example.com/docs`. Working browser-driving code, called the executor, does more on the Claude API: when it answers a navigation call or a tab-management call, it also attaches a block describing tab state. For a page load, that block lists `tabs` with `tab_id`, `title`, `url`, and `active`. The block goes in the `tool_result` content list, and its `type` is `browser_state`.